A telecom operator's engineers triage alerts in a vendor's Claude-based monitoring tool. One of the operator's Claude organizations is in the Cyber Verification Program, and another belongs to a different Anthropic access program. The vendor has asked the operator to apply for additional safeguards, and the developer wonders whether the existing memberships will clash.

One answer is settled: Enterprise Frontier Safeguards (EFS, in beta) can be combined with the Cyber Verification Program. The other membership needs checking, because EFS can't be combined with some Anthropic access programs.

The developer should list which programs each of the company's organizations uses and give that list to the Anthropic account team or to Anthropic support. A separate limit also applies to requests through the vendor: the data retention exemption doesn't cover Cyber Verification Program requests, even though EFS can be combined with that program.